**Q: My laptop doesn't have git. Since cwc-makers clones a repo, I have to install git before setting up the Cardputer, don't I?**

No, git is optional. The `/maker-setup` command of the cwc-makers plugin normally clones the `moremas/build-with-claude` repository, but it falls back to a curl+tar download if git is missing.

What cwc-makers does require is Python 3.10+ on the host machine, which is the computer that you plug the M5Stack Cardputer-Adv into over USB-C. Check that version of Python before you type `/maker-setup` in Claude Code to start onboarding the device.